`anthropic-version` and `anthropic-beta` are the two optional headers of the Claude API's Delete a Telemetry Destination endpoint, a beta organization endpoint at `DELETE /v1/organizations/telemetry_destinations/{destination_id}`. The `anthropic-version` header is a string, for example `2026-10-21`. The `anthropic-beta` header is an array of AnthropicBeta values. A curl call passes the first one like this:

```bash
-H 'anthropic-version: 2026-10-21'
```